**Secrets whose exposure counts as an MCP tunnel compromise**

The compromise response for MCP tunnels in Claude Enterprise applies when any of these could have been exposed:

- A connect token and a setup token, both of them
- The private key of your certificate authority (CA)
- The private key of the server certificate
- The `mcp-tunnel` Secret or the `data/` directory, which can hold such a private key

Proof of theft isn't required. The possibility that one of these was exposed is sufficient to start the response, which shuts the tunnel down and replaces it.